**Switching on tools one release at a time**

A film-production scheduling app has a remote server with many tools, and the team tests them one by one. They want everything off to begin with, then a single small edit whenever a tool passes testing.

The MCP connector, a beta Messages API feature for remote Model Context Protocol (MCP) servers, supports this through the MCPToolset, the `mcp_toolset` object in `tools`. It has two layers of settings. `default_config` gives the default for the server's tools. `configs` is an object whose keys are tool names and whose values are the settings for that individual tool.

```json
{
  "type": "mcp_toolset",
  "mcp_server_name": "shoot-schedule",
  "default_config": {"enabled": false},
  "configs": {
    "tool1": {"enabled": true}
  }
}
```

When `tool2` is ready, the team adds `"tool2": {"enabled": true}` inside `configs`. This layout goes with a beta header such as `mcp-client-2025-11-20`, and `"shoot-schedule"` is the `name` of an `mcp_servers` entry.